Several kinds of practice count toward a student's study plan in the claude-for-legal law-student plugin from Anthropic. Completed Socratic drilling and IRAC practice sessions are appended to the plan's session history, through `/law-student:socratic-drill` and `/law-student:irac-practice`. Flashcard results can land in the plan too, when `/law-student:flashcards` is run with the `--session <n>` option.

```
/law-student:socratic-drill
/law-student:irac-practice
/law-student:flashcards --session <n>
```